**Worked Example: Apex and Flow Work with the Salesforce Development Plugin**

This example follows a developer using Salesforce Development, which its Claude marketplace listing describes as the foundation plugin for building apps and agents on the Salesforce Platform.

**Preparation.** The developer installs the Salesforce CLI, Node.js LTS and Python 3.8+, then authorizes the org with `sf org login web`. After installing the plugin, the developer opens a Salesforce DX project.

**Writing a class.** The first request is for an Apex service class. This belongs to `platform-apex-generate`, the plugin's primary Apex authoring skill, which handles class generation, refactoring and review.

**Running a snippet.** Next the developer pastes some code and types "run this anonymous apex". That phrase triggers `platform-apex-anonymous-run`, which runs anonymous Apex against the connected org, captures the debug log and surfaces errors. A `.apex` file is accepted as well as a pasted snippet.

**Troubleshooting.** Suppose the run hits a governor limit. Log analysis goes to `platform-apex-logs-debug`, which troubleshoots Salesforce debug logs with 100-point scoring and also covers stack traces.

**Adding automation.** The developer then asks for a Record-Triggered flow. The `automation-flow-generate` skill generates it using the MCP tool `execute_metadata_action`. Both before-save and after-save variants are within its scope, along with Screen and Autolaunched flows.

**What else is covered.** Beyond Apex, the plugin handles metadata authoring, deploy/retrieve with safety gates, security review, reporting, and discovery of what the org has installed versus what is available.